**Q: I've run trained staff on Excel-based grant reviews for years. What went wrong with that approach at the McGovern Foundation before Grant Guardian?**

Edge cases were the trouble. Before it built Grant Guardian with Claude, the Patrick J. McGovern Foundation trained staff to extract specific financial metrics in an Excel-based process, but they frequently met cases that required individual judgment calls. Nick Cain, the foundation's Vice President of Strategy & Innovation, gave an example: "People would add comments saying they pulled in a number but noticed the date cutoff was different, so they did some back-of-the-envelope math to adjust it. That was reasonable, but the next person wouldn't necessarily make the same decision." Anthropic's case study says the foundation now applies standardized logic to every financial review.